The content lead at a travel agency has a long, signed-off document about how the company writes. His staff draft with ChatGPT and with Claude, and each person pastes in a different excerpt, so the results vary. He wants one short set of instructions that everyone can reuse.

This job matches brand-voice-agent-handoff, one of the skills in the Brand Tone Skills - Automations.app plugin in the Claude marketplace. The skill takes an approved brand voice guide and converts it into three things: concise, reusable AI writing context, templates, and review instructions. It is meant for handing brand rules to ChatGPT, Claude or other AI agents, so it suits a team that uses more than one assistant. Its starting point is a guide that has already been approved, which means he supplies his signed-off document to brand-voice-agent-handoff as the material to convert.